`id-token: write` is a GitHub workflow permission that is required for OIDC (OpenID Connect) authentication. A workflow that runs Claude Code Action (`anthropics/claude-code-action`) against AWS Bedrock, GCP Vertex AI or Microsoft Foundry with OIDC must grant it. All three provider examples in the action's cloud providers documentation include it in a `permissions` block with the same comment:

```yaml
permissions:
  id-token: write # Required for OIDC
```